**I told Claude up front, "build it and go straight to the price." Doesn't that count as my approval?**

No. The rfq-to-quote skill in Claude for Manufacturing treats a request made before the model was on screen as generic continuation, and your sentence is the very example it gives. Such a request is not a yes at Gate 3, the checkpoint where an estimator confirms the internal estimating model before hours are derived. The rule is that the turn that shows the model does not also confirm it. Claude will therefore build the model, display it and pause for your response. An override is a different and explicit thing, in which the estimator says to quote on the unconfirmed model.